For a surf-shop newsletter, Inés needs an agent that looks up current competition results on the web but has no business with a command line. She wants separate switches, not one all-or-nothing setting.

The built-in agent toolset of Claude Managed Agents (beta, header `anthropic-beta: managed-agents-2026-04-01`) gives her that. The names `bash`, `web_fetch` and `web_search` can each appear in the `configs` array of the `agent_toolset_20260401` entry, and each has its own `enabled` field. In the `tools` array of her `POST /v1/agents` request she writes:

```json
{
  "type": "agent_toolset_20260401",
  "default_config": { "enabled": true },
  "configs": [
    { "name": "bash", "enabled": false },
    { "name": "web_fetch", "enabled": true },
    { "name": "web_search", "enabled": true }
  ]
}
```

Turning the web tools on is justified here because the job, as she has described it, needs the web. For a general-purpose or open-ended job, `web_fetch` and `web_search` should stay at `"enabled": false`.